The call script format in the Common Room plugin's compose-outreach skill has three timed parts. The Opening takes 10-15 seconds, the Value Bridge (the case for why the call is worth the prospect's time) takes 20-30 seconds, and the Ask takes 10 seconds. The skill's formats guide describes the script as "a guide, not a word-for-word read". The plugin is partner-built and sits in Anthropic's knowledge-work-plugins repository on GitHub.